Anneliese is preparing a lunchtime workshop where eight colleagues will chat with their Claude Code sessions from a browser. She needs a checklist so that nobody stalls on setup.

The demo she wants is fakechat, a channel (an MCP server that pushes events into a running Claude Code session) with a chat UI on localhost. Channels are in research preview. Her checklist has three items:

* Claude Code is installed and authenticated with a claude.ai account or a Claude Console API key. Channels are not available on Amazon Bedrock, Google Cloud's Agent Platform, or Microsoft Foundry.
* Bun is installed, because the pre-built channel plugins are Bun scripts.
* In a Team, Enterprise, or managed Console organization, an admin has enabled channels in managed settings.

Each attendee checks for Bun with this command and installs Bun if it fails:

```bash
bun --version
```